**Q: Setup steps for Claude on Apple Watch?**

There are two steps, and the first happens on the phone. Update the Claude app on your iPhone. Then open Claude on your Apple Watch, keeping the iPhone nearby as you do it. From there, Claude for Apple Watch lets you start a new voice conversation or approve actions. Should Claude be missing from the watch, Anthropic's fallback is to install it from the Watch app on your iPhone. Enterprise users have one more thing to check, since the feature was off by default at launch on that plan and an owner can turn it on.